**Benefits of evaluation-first prompt development**

The evaluation-first approach, in which a prompt is scored by an evaluation pipeline and improved according to objective metrics, is data-driven. It lets a developer working with the Claude API do four things:

- Identify weaknesses before they become production issues.
- Compare different prompt versions objectively.
- Iterate with confidence based on measurable improvements.
- Build more reliable AI applications.

These gains come with more work and cost than lighter testing.